The automated misuse review in Anthropic's Enterprise Frontier Safeguards, which flags signs of serious AI misuse for human review, is seen by KPMG as a natural extension of its Trusted AI approach and an enhancement to its existing risk management processes. KPMG US Vice Chair Todd Lohr said so in November 2026. He argued that combining automated monitoring, KPMG human oversight, governance controls, and independent assurance creates a stronger and more resilient framework than any one approach alone.